**Q: Hi! I'm building a small tool to keep a Zoom Phone private directory up to date: adding people, editing them, removing them, and seeing who's in it. What scopes go with those calls?**

Each of the four Private Directory endpoints has its own granular OAuth scope, according to the reference in the Zoom plugin from Anthropic's knowledge-work-plugins repository. Three use the singular resource `private_directory_member`, while listing uses `list_private_directory_members`:

```
phone:write:private_directory_member:admin        # add members
phone:update:private_directory_member:admin       # update a member
phone:delete:private_directory_member:admin       # remove a member
phone:read:list_private_directory_members:admin   # list members
```

Every one of them is also listed with `:master` in place of `:admin`.